**PR Steward compared with the `/ship` command**

On November 23, 2026, Anthropic announced Claude Ship in beta for GitHub repositories on Team and Enterprise plans. The announcement described two ways of having Claude work on feedback and failing checks on a pull request: PR Steward, an agent within Claude Ship, and `/ship`, a new command in Claude Code.

| | PR Steward | `/ship` |
|---|---|---|
| What it is | An agent in Claude Ship | A command run in Claude Code |
| Status at announcement | Public beta | Rolling out |
| What it does | Works on failing checks, merge conflicts and review feedback | When a change is finished, Claude opens the pull request, reviews it, and works on feedback and failing checks |
| Stated limit | Designed not to approve or merge pull requests | Works while the user's session stays open; monitoring isn't available on native Windows |
| How usage is counted | Billed on tokens through usage credits, separately from the plan's included usage | Regular Claude Code usage |

The overlap lies in feedback and failing checks, which both handle. Anthropic's description of `/ship` adds opening the pull request and reviewing it, while its description of PR Steward adds merge conflicts. A developer who has just finished a change in Claude Code can run `/ship` and keep the session open while Claude works. That run is counted with the developer's other Claude Code activity, whereas work done by PR Steward draws on usage credits.